**Printing control chart figures when nothing drifted**

"Computed, no drift found" counts as a result, and a chart nobody can see is the claim a quality manager tests first. For that reason an in-control process, a run rule that found nothing or a thin finding still gets its numbers shown. Five rows appear in the figures block on every run with measurements: centreline, upper control limit (UCL), lower control limit (LCL), the basis in chart, points and runs, and the run rule with its outcome. A run lacking any measured characteristic skips them and lists that under checks that could not run. The requirement comes from root-cause-capa in Anthropic's Claude for Manufacturing plugin.